The (+) button in Claude's chat bar opens a file browser for attaching documents to a conversation. When Claude is asked to organize business finances, the one required piece of context is a spreadsheet or CSV file holding the invoice data, and the (+) button is one way to provide it. Dragging the files and dropping them into the chat box area is the alternative. Once the records are attached, Claude can analyze and organize them and add spreadsheet features that make the data easy to understand.